After a successful beta request to create an organization webhook endpoint in the Claude API, the response identifies the endpoint by `id` and gives its destination in `url` and its event types in `enabled_events`. It reports `state` and `disabled_reason`, the label `name`, the notes in `description`, and the `signing_secret`, which no other response returns. RFC 3339 timestamps such as `2019-12-27T18:11:19.117Z` record creation in `created_at` and the last change in `updated_at`. This return type of `POST /v1/organizations/webhooks` is named `BetaNewOrganizationWebhookEndpoint`.